A platform engineer at an online grocer is mapping out the types her team's browser integration will use. She wants to know whether settings can be adjusted for one browser action at a time, and what the matching type for each action is called.

The Claude API's beta Messages reference defines per-action config override objects for the browser toolset. Each object holds the config overrides of a single action:

- `BetaBrowserHoldKeyConfig` belongs to `hold_key`.
- `BetaBrowserHoverConfig` belongs to `hover`.
- `BetaBrowserJavaScriptExecConfig` belongs to `javascript_exec`.
- `BetaBrowserKeyConfig` belongs to `key`.
- `BetaBrowserLeftClickConfig` belongs to `left_click`.

These five are not the whole set, since actions such as `find` and `form_input` have their own config objects too. She should also keep them apart from the input types: `BetaBrowserHoverInput` describes where the cursor moves in a call, whereas `BetaBrowserHoverConfig` carries the overrides for `hover`.